Three environment variables have to be exported before Anthropic's sector-research agent can be deployed as a Claude Managed Agent: an Anthropic API key in `ANTHROPIC_API_KEY`, plus the CapIQ and FactSet MCP URLs in `CAPIQ_MCP_URL` and `FACTSET_MCP_URL`. With those set, the following command, run from the template's directory in the anthropics/financial-services repository, deploys the `market-researcher` template:

```bash
../../scripts/deploy-managed-agent.sh market-researcher
```